**Why a device asks the provider for a review with the setting off**

Once Claude Code's built-in safety check has ended for all organizations (February 16, 2027), a device on an LLM gateway that runs Claude Desktop 19.9903.1 or later requests the provider's Auto mode review regardless of **Server-side Auto mode checks** being turned off. Only the review of shell commands in **Manual** mode is excepted from this. Admins should therefore stop counting on that deprecated setting and look to its replacement, **Allow Auto mode**, whose key is `autoModeEnabled`.